**How detailed should a prompt for Claude be?**

*Question:* I've always kept my prompts to a few words, on the theory that the model will work out the rest. Is that the right approach with Claude?

*Answer:* Not if those few words leave things out. Give Claude very specific instructions about exactly what you'd like it to do. Anthropic's AI model has no context about you, your task, or your organization, so treat it like a newly-hired contractor who needs a proper brief.

"Summarize this report" leaves most decisions open. A more specific version is: "Summarize this report in five bullet points for a sales manager, covering only the results by region." The second prompt names the format, the reader, and the scope. The Claude API Docs have more information on effective prompt design.